A data analyst is charting agent spending over a month from his company's LLM gateway logs. Some agent identifiers from Claude Code show up once and never return, while others come back after a connection drops. He suspects a logging bug.

The logs are accurate, because Claude Code assigns the value of the `x-claude-code-agent-id` header in two ways. A subagent, an agent spawned inside a session, gets a freshly generated ID each time Claude Code spawns it. Teammate agents, the named members of an agent team, reuse a stable name-based ID across reconnections.

For the chart, this means a subagent ID stands for a single spawn, so running a similar subagent again produces a new ID. A teammate's ID can be followed through reconnections. The analyst should track teammates by ID and treat each subagent ID as belonging to one spawn.